The judgment call is the part of an agent-sdk-workshop breakout where the obvious move is wrong and a well-prompted agent catches it. A breakout is an agent scenario in Anthropic's agent-sdk-workshop repository that attendees run and refine, and every good one contains such a moment. Getting the agent to handle the judgment call correctly is the goal that attendees iterate toward as they work on the breakout.